After a long, lively chat with Claude about possible futures, Jonah closed the window. A week later the environmental science student remembered only that it had been interesting.

The last stage of the career exploration exercise in Claude Academy's "AI in career planning" lesson, from the AI Fluency for Students course, prevents that loss. The student creates a career map, a record of where the exploration led, in four steps:

1. Ask the AI to summarize potential paths based on the discussion.
2. Identify 2-3 roles that genuinely interest you.
3. Note the skill gaps between where you are and where you want to be.
4. Save the exploration for reference.

Next time, Jonah can request the summary before leaving, choose the two or three roles himself, write down what he would still need to learn for each, and keep the result. The steps work with Claude or another AI.